**Do I need a lock on the conversation during compaction?**

*Backend dev. I was going to queue incoming user messages until the summary call returns.*

No queue is needed. On-demand compaction on the Claude API (beta `compact-2026-09-04`) can run alongside the conversation: keep taking new turns against the full history while the compaction request is in progress. The one constraint is that nothing already sent gets edited, so only append. When the signed `compaction` block arrives, the next request drops exactly the messages you sent for compaction from the front and puts the block first. Everything appended in the meantime stays, thinking included, and keeps verifying.